**Q: I help maintain an open-source project, and someone in our chat mentioned that Anthropic put up something like $35 million for open-source security around the time Mythos 5 came to Claude Security. Is that figure right?**

Yes, the figure is correct. In its August 21, 2026 announcement, Anthropic said it was launching a $35M fund to help secure open-source software. The fund was one item in a changelog entry whose main news was that Claude Mythos 5 had become available in Claude Security, in public beta, for security teams on Claude Enterprise plans. Anthropic's wording was "We're also launching a $35M fund to help secure open-source software," so the stated purpose of the money is the security of open-source software.